**Sessions, skills and plugins after an organization UUID change**

Users of a third-party (3P) Claude Desktop deployment may find that earlier sessions, skills and plugins did not carry over after a configuration change. The app keeps local data under the organization's UUID and does not migrate it when an administrator replaces that UUID with another. The setting to check is `deploymentOrganizationUuid`: whatever was saved under its old value remains with the old value.